**I think a Zoom personal-room meeting can be created through the API with no start time at all. Is that so, and what does the request look like?**

That matches the meeting lifecycle example in the Zoom plugin from Anthropic's knowledge-work-plugins repository. Its PMI (personal room) meeting gives neither a `start_time` nor a `duration`. The meeting uses `type: 3`, which the example describes as recurring with no fixed time, and the setting `use_pmi: true`. The sample also sets `join_before_host: true`.

```javascript
const pmiMeeting = {
  topic: 'My Personal Room',
  type: 3,  // Recurring with no fixed time (PMI)
  settings: {
    use_pmi: true,
    join_before_host: true
  }
};
```

As with the example's other meeting objects, this one is sent as the JSON body of a `POST` to `https://api.zoom.us/v2/users/me/meetings`.